Headcount, attrition risk, compensation gaps and time off are the subjects that one Claude Marketplace listing gives as examples of what users can ask Claude about, and it adds that the list is not complete. Its claim is that people "get instant answers without switching tools". The listing belongs to Shapes, whose Shapes MCP gives Claude a direct connection to live HR data.